`tres-recon-gaps` is the TRES Finance plugin's skill for reconciliation gaps, the differences between the TRES ledger and on-chain balances. Running in Claude Code, it queries those gaps, displays them and resolves them. The display takes the form of an interactive HTML dashboard, which offers plug-once and auto-fill actions for dealing with the gaps.